**My kid's classmates use Solvely's "Study Mode." Isn't that basically an answer checker?**

It is meant to do more than check answers. Study Mode is part of the homework support in Solvely.ai, a learning platform powered by Claude. Anthropic's case study of Solvely describes it as walking students through each step of the solution as a tutor would. The stated aim is to foster genuine understanding rather than just answer-checking. This fits Solvely's homework support in general, which guides students through problem-solving with step-by-step explanations.